**Troubleshooting: `invalid_request_error` on a `max_tokens: 0` request**

*Symptom.* An application sends a Claude API request with `max_tokens: 0` in order to pre-warm the prompt cache, meaning to write the shared prefix to the cache before users arrive. The API answers with `invalid_request_error`.

*Cause.* `max_tokens: 0` is rejected in several combinations, and any one of them is enough to trigger the error. Check the request against this list:

| Found in the request | Result with `max_tokens: 0` |
|---|---|
| `stream: true` | `invalid_request_error` |
| `thinking.type: "enabled"` | `invalid_request_error` |
| `output_config.format` | `invalid_request_error` |
| `tool_choice` of `{"type":"tool"}` | `invalid_request_error` |
| `tool_choice` of `{"type":"any"}` | `invalid_request_error` |
| Submitted inside a Message Batches request | `invalid_request_error` |

*Fixes.* If the warm call was copied from a streaming request, remove `stream: true`, since a pre-warm cannot be streamed. If it inherited `output_config.format` or one of the two listed `tool_choice` values, drop that field from the warm call. If it was queued through Message Batches, take it out of the batch and send it as an ordinary request, such as `client.messages.create` in the Python SDK.

*The case without a clean fix.* The setting `thinking.type: "enabled"` turns on extended thinking. Because the API refuses it together with `max_tokens: 0`, a pre-warm has no way to carry the same thinking configuration as extended-thinking traffic. Removing the setting clears the error, but the warm call then differs from the real requests. Read `cache_read_input_tokens` on the first real request to learn whether the entry was used.